**After a twenty-step job, Claude Fable 5.1's final message mentioned only the last thing it did. Bug?**

This matches the model's default behavior. During long tool-calling turns, Claude Fable 5.1 writes fewer user-facing updates than Claude Fable 5 does. The tendency grows stronger at higher effort (the setting that balances intelligence, latency, and cost) and in longer tool chains. Users notice it in two ways: the agent goes quiet for minutes at a time, or the closing message covers the last step and not the whole task.

Before changing prompts, confirm that your client receives progress updates, because the `thinking` blocks carrying them are empty under the default `thinking.display` of `"omitted"`. A short system prompt line can then request a closing recap that stands on its own.